Comparing versions of a Claude app means rerunning one eval under different settings, and the Claude API skill puts those settings on the command line. The variant comes from `--variant`, the model from `--model`, the repetitions from `--reps` and the timeout from `--timeout-s`. Either JavaScript runtime works, `bun` or `node`, depending on what PATH offers. All four flags belong to the skill's eval runner template, `shared/evals/report/runner-scaffold.mjs`.